**Rehearsal notes: showing a live session on a projector with `ant`**

The demo follows a Managed Agents session (a beta resource of the Claude API) from a terminal, using the Anthropic CLI, `ant`. These notes record the output choices for each part.

**The menu.** `--format` accepts `auto`, `json`, `jsonl`, `yaml`, `pretty`, `raw` or `explore`. Left unset, it is `auto`, which means indented JSON. `explore` is an interactive TUI.

**Part 1: events appearing live.** The audience should see each event at the moment it arrives. For a live `stream` command, that calls for `--format yaml` with `-r` (`--raw-output`, the flag that unquotes strings) left off the command line.

**Part 2: a short recap of past events.** The first rehearsal used a list command with `--max-items 5` and no `--format`. The cap had no effect, because the command opened `explore`. On lists and streams, that interface ignores three flags: `--transform` (the GJSON path that filters the response), `-r` and `--max-items` (the cap on total results). Adding `--format json` is the remedy for a list:

```sh
ant beta:sessions:events list --session-id session_01... --max-items 5 --format json
```

**Part 3: the script handed out afterwards.** It reads the same events by program, and here `yaml` is the wrong pick even though Part 1 relies on it. As of `ant` 2.17.0, lists and streams rendered as `yaml` come out as a single YAML list, unlike in earlier versions, and attendees may have either side of that change installed. The script uses `jsonl`:

```sh
ant beta:sessions:events list --session-id session_01... --format jsonl
```